A jewelry maker has one still photo of a necklace and wants it to move gently for a social post, with nobody speaking. She notices a model whose name abbreviates "image-to-video" and assumes that it is the obvious pick.

The `quickdesign` skill, Claude's guide to the `quickdesign` media CLI, warns that the "i2v" in `seedance-2.0-i2v` is misleading. The reference-to-video model `seedance-2.0-r2v` also accepts a single-image-to-video flow: Claude just passes one `--reference-image`. The skill calls the reasoning from "animate static images" to i2v a silent regression.

R2V therefore remains the default even for one still image with no speech. In the skill's view, i2v adds nothing and forfeits primitives, meaning `@Image1` references, multiple `--reference-image` flags and `--reference-audio` voice continuity, that her next iteration may need.